Yusuf is planning a rewrite in which one helper builds an API while another builds the client, and the two would need to exchange messages as details change. He assumes Claude Code's ordinary helpers can do that.

They can't. Subagents, the isolated Claude instances that Claude Code spawns for a task, report back to the main conversation but can't talk to one another. For work where agents need to communicate, Anthropic recommends agent teams. Agent teams coordinate across separate sessions rather than within one, which makes them heavier and more expensive. Yusuf's plan depends on direct coordination, so agent teams fit it; if the two jobs only needed to return results to him, subagents would be the lighter choice.